The SharedArrayBuffer and Gallery View reference in the partner-built Zoom plugin for Claude lists three questions for diagnosing a gallery view or performance issue in a Zoom Meeting SDK Web app. The first is whether the app uses Client View (CDN) or Component View (npm). The second is whether the app is served over HTTPS. The third is whether the browser reports cross-origin isolation, meaning that this check holds:

```js
crossOriginIsolated === true
```